Because the shipping subagent refuses to work without a tracking id, the instruction "route to shipping first" was impossible to follow as written, and it contradicted "always call orders before shipping". The planned merge of the two subagents eliminates the pair. The same 2026-10-09 audit of the support-desk example in anthropics/single-agent-loop-kit noted that the returns-routing rule risks losing half of a two-part request, and judged "Think step by step" a holdover written for older models. `PLAN.md` records these as "Router rules that conflict or have aged".